**What goes into `messages` on each browser turn**

*To keep history small, I append only the `tool_use` blocks from Claude and only results for actions that really ran. Any problem?*

Both shortcuts depart from Anthropic's manual loop for the beta browser toolset in the Python and TypeScript SDKs. Each turn there adds two messages. The `assistant` message holds all of `response.content`. The `user` message holds one `tool_result` block per toolset call of that turn, in the order the calls appeared, and calls skipped after a failure are included.

```python
messages.append({"role": "assistant", "content": response.content})
# fill results with one tool_result block per call, run or skipped
messages.append({"role": "user", "content": results})
```

If Claude makes four calls and the second fails, `results` has four blocks: one success, one error, and two "not executed" answers.